A finance systems administrator is writing an internal guide and wants one section on the things Claude can build or set in motion in the company's Cube account, separate from what it can look up.

The Cube Software listing in the Claude marketplace shows the tools of the Cube MCP server, which connects Claude to Cube. Nine of them are creation and action tools:

```
create_dashboard
create_dimension
create_formula
create_planning_table
create_tag
create_task
create_workflow
duplicate_scenario
initiate_import
```

Seven begin with `create_` and cover dashboards, dimensions, formulas, planning tables, tags, tasks and workflows. The remaining two are `duplicate_scenario` and `initiate_import`. The listing describes duplicating a scenario as a way to test assumptions without touching the plan of record. The administrator can also note the listing's statement that a user's Cube permissions are enforced on every request.